**System card contents: evaluations and decisions**

For Claude Fable 5.1 and Claude Mythos 5.1, the system card carries two kinds of information. The first is the safety evaluations of the models. The second is the deployment decisions made about them. Both kinds apply to both models, since the card at https://www.anthropic.com/claude-fable-5-1-mythos-5-1-system-card is a joint one. Claude Mythos 5.1, released September 1, 2026, is Claude Fable 5.1 for verified organizations, and an organization requests access by applying to the Anthropic verification program that covers its use case.